After a quarter of planning meetings, a chief of staff at a travel agency has both short write-ups and full records of what was said. He wonders whether brand discovery needs both or whether one kind can be skipped.

His team uses Granola, which the discover-brand skill in Tribe AI's Brand Voice plugin for Claude Cowork describes as an AI notepad for meetings. Granola captures meeting notes as well as transcripts, and the skill treats both as valuable. The notes earn their place because they often contain summarized brand decisions and action items. For transcripts, the skill retrieves the full text from high-signal meetings. The chief of staff should therefore expect both kinds of Granola record to be of interest when the skill searches for brand material.